**Q: If I load our company plugin with `--plugin-dir`, sec-default should recognize it from the manifest name and let it register tools, no?**

It won't. Under Claude Code's sec-default mod, a `user`-tier plugin keeps its own name at `tool.register` exactly when the id the engine recorded is one that managed `enabledPlugins` turn on. That id is `<name>@<marketplace>`, the settings key the loader resolved, never the manifest; its name is everything before the last at-sign. Ids are compared as the engine compares them: NFC, then lower case. With `--plugin-dir` the id is always `<name>@inline`, which never matches. Neither does a same-named plugin from another marketplace, one whose name only folds to the organization's, or an id listed only in `prependPlugins` or `appendPlugins`.